A shift supervisor at a water utility would like to describe a chart in a sentence and have it created in TDengine IDMP. She isn't sure whether the system's AI features are available to her, or whether there is data they can work with.

The skill for this is `idmp-ai`, the IDMP AI skill in the TDengine IDMP Plugin on the Claude plugin marketplace. Her two doubts come first among its listed uses, which begin with confirming AI availability and usable data. The same skill creates analyses or panels from prompts, which is the result she is after.

It has two further uses that could help her. If she doesn't know what to ask, `idmp-ai` generates recommended questions or panels. If she wants to look at conversations held with the AI, the skill is also used to inspect chat sessions.